Skipping an upload during setup of Anthropic's legal-clinic plugin (claude-for-legal repository) has specific effects. Drafts from `/draft` fall back to state formatting defaults when local court rules are absent, and student onboarding through `/ramp` stays thin without a handbook, teaching commands and leaving out the clinic's own procedures. Claude is told to flag these gaps to the professor after setup, in wording such as "`/draft` will use state defaults for formatting — upload local rules when you have them." The instruction is part of the cold-start-interview skill.